Custom skills for Claude are packages of specialized expertise that an organization builds itself. Each one teaches Claude something particular to that organization: its unique workflows, its domain knowledge or its best practices. They sit alongside a separate category, Anthropic's pre-built skills, which include Excel, PowerPoint and PDF. The difference lies in authorship, since Anthropic supplies the pre-built skills while the organization creates a custom skill from its own know-how.